**My agent has several tools that return useful links, plus one that executes Python that Claude writes. Can I stop web fetch from trusting just that one?**

Name it in an `"except"` filter under `client_tool_results`, part of the `url_sources` parameter on the Claude API's web fetch tool. A code runner returns whatever the code prints, including any URL Claude put there, and this filter stops those results from counting as a URL source:

```json
{
  "tools": [
    {
      "type": "web_fetch_20260318",
      "name": "web_fetch",
      "url_sources": {
        "client_tool_results": {
          "type": "except",
          "tools": [{ "type": "tool_reference", "name": "run_code" }]
        }
      }
    },
    {
      "name": "run_code",
      "description": "Run Python code and return its output",
      "input_schema": {
        "type": "object",
        "properties": { "code": { "type": "string" } },
        "required": ["code"]
      }
    }
  ]
}
```

Your remaining client-side tools can still return text Claude wrote, for example in an error message that quotes it. Setting `client_tool_results` to `{"type": "none"}` excludes them all.